Programmatic Tool Calling (PTC), a Claude API capability in which Claude writes code that calls tools within the Code Execution environment, can dramatically reduce token consumption. The code Claude writes can remove irrelevant content from tool results before that content reaches the model's context window. Grepping a large, noisy file for key information is a typical case: the search happens in code, and the unrelated parts of the file are dropped instead of being loaded into context.